Who makes the calls decides how a program gets token-based admin access to a Claude Console organization. When an unattended job runs on a platform with an identity provider, the answer is Workload Identity Federation, set up by an admin through a federation rule that grants the needed scope. When a human is typing commands, the answer is a sign-in through the `ant` CLI. Both paths end in an access token carrying the scope named `org:admin`.